Claude 3.5 Haiku gained support for latency-optimized inference in Amazon Bedrock on December 3, 2024, in public preview. Latency-optimized inference is a faster way of running the model, powered by AWS's Trainium2 AI chip. Anthropic said that with latency optimization enabled, Claude 3.5 Haiku could deliver up to 60% faster inference speed, and that the model became significantly faster without compromising accuracy.